# Worked example: reading a Get RBAC Role response

An administrator at a Claude Enterprise organization has the ID of a role and wants to see which role it is. The Claude API answers that question with Get RBAC Role, `GET /v1/organizations/rbac_roles/{rbac_role_id}`, which retrieves one RBAC (role-based access control) Role by ID. The endpoint is part of the RBAC Roles API, which is limited to Claude Enterprise organizations.

When the call succeeds, the status is HTTP 200 and the body is an `RBACRole` object. A sample looks like this:

```json
{
  "id": "rbac_role_016J8xVtKpDq3Wy9ZmN2hR4s",
  "created_at": "2024-10-30T23:58:27.427722Z",
  "display_name": "Project Editor",
  "source": {
    "type": "built_in"
  },
  "type": "rbac_role",
  "updated_at": "2024-10-30T23:58:27.427722Z"
}
```

Six top-level fields appear in the sample: `id`, `created_at`, `display_name`, `source`, `type` and `updated_at`.

The `id` here is `rbac_role_016J8xVtKpDq3Wy9ZmN2hR4s`, which begins with the prefix `rbac_role_`. The `display_name` answers the administrator's question, since this role is called "Project Editor".

The key `type` shows up twice, and the two should not be confused. At the top level, `type` is `"rbac_role"`. Inside the nested `source` object, `type` is `"built_in"`, so the whole object reads `{"type": "built_in"}`.

Both `created_at` and `updated_at` are timestamps written as strings. In this sample they hold the same value, `2024-10-30T23:58:27.427722Z`: a date, the letter `T`, a time with six fractional digits, and a closing `Z`.